`display_name`, a header's `name` and `username` are the name fields of a Claude Tag Bundle credential, and their limits use different units. `display_name` is measured in characters, up to 255. A header's `name` is measured in bytes, up to 128. `username` is also measured in bytes and must be 1–512. The Claude Tag API (beta, Claude Enterprise organizations only) responds to a value outside its limit with `400` and no error code.